**Q: Batches mostly finish in under an hour, so a book-length draft through Claude's 300k beta should be back over lunch, right? And what does it cost?**

Don't count on lunch. Most ordinary batches on the Message Batches API do finish in less than 1 hour, but generating one 300,000-token response can take over an hour by itself. Extended output is the batch-only beta, enabled by the `output-300k-2026-03-24` header, that allows responses of that length on models such as Claude Opus 5.5. Schedule these jobs around the 24-hour batch processing window.

On cost, standard batch pricing applies. The tokens of an extended output request are billed like those of any other batch request.